The `initialize` handshake is the fallback for a Model Context Protocol (MCP) stdio client that supports both modern (per-request-metadata) versions and a legacy version. Under specification 2026-07-28, the client falls back after its `server/discover` probe gets either an error that is not a recognized modern JSON-RPC error, or no response within a reasonable timeout. Both results identify the server as legacy. A recognized modern error such as `UnsupportedProtocolVersionError` does not trigger the fallback.